**What the Host Controls and What Is Fixed in Tracy AI Interviewer**

Tracy AI Interviewer, Qode's plugin in the Claude marketplace, runs one-to-one AI interviews on behalf of a host, the person who sets them up. Its listing leaves some matters to the host and fixes others in place. The comparison below separates the two.

| Matter | Left to the host | Fixed, according to the listing |
|---|---|---|
| Interview content | The host says who is being interviewed and what they want to learn, then reviews and edits the questions in the chat and saves the interview. | Tracy's suggestion consists of a title, 5 to 8 questions and the fields each result should report. |
| Disclosure | The host has no option to remove the AI notice. | Every invitation and interview begins with a fixed notice that the participant is speaking with an AI. |
| Judgment | A person makes the decision, and the host is told to review every result personally before acting on it. | Tracy does not score, rank or reject people, and it never makes a decision about a participant. |

The host's influence is greatest over the content. Tracy's questions are suggestions, and the host can edit them before the interview is saved.

Disclosure works the other way. The notice about speaking with an AI appears at two points, the start of the invitation and the start of the interview, and its presence is not a host setting.

Judgment rests with people. A recruiter who wants candidates ordered from best to worst will not get that ordering from Tracy AI Interviewer, because the listing says it does not rank anyone.